**Q: Skill's already approved. How do I make it mandatory, or change which groups get it?**

For a Claude Team or Enterprise organization, go to Organization settings > Plugins & skills, select the "Inventory" tab, and click the menu button at the end of the item's row.

Under Default access, choose how the skill or plugin is offered:

- Available to install
- Installed by default
- Not available
- Required

"Required" is the option to look at for a mandatory skill. To set access for specific groups, use "Group access…" in the same menu. From there you can also view details and files, view version history, and copy a link to share with users.